**Q: Each task in my Claude app's eval makes several model calls. What number goes in the `latency_s` field of a result row: the sum, the first call, something else?**

That depends on which wait your latency work chose to optimize. Every row's `latency_s` should carry that task's value on the chosen metric.

- **Time to finish:** record the seconds for the whole task.
- **A first-token metric:** record the value for the task's first call.

Suppose a task makes three calls. Under time to finish, `latency_s` covers the task from start to end. Under a first-token metric, only the first of the three calls supplies the number. Settle the metric before you start the latency hill-climb, then fill each row in `results.jsonl` accordingly.